Kwame's product-manual search keeps missing passages that he knows hold the answer. He wonders whether attaching a short overview to each passage is worth the effort.

That technique is summary indexing, Level 2 in the Claude Cookbook's "Retrieval augmented generation" guide (July 2, 2024). The Python notebook embeds each chunk's heading, text and summary together with Voyage AI's `voyage-2` model:

```python
texts = [
    f"{item['chunk_heading']}\n\n{item['text']}\n\n{item['summary']}" for item in data
]
```

In the recorded run over 100 questions on the Claude Documentation, summary-indexed retrieval reached average precision 0.4533, average recall 0.7142 and average MRR (mean reciprocal rank, which rewards ranking a correct chunk early) 0.7733. The basic RAG baseline scored 0.43, 0.66 and 0.74, so all three improved.

That run used Claude 3 Haiku for generation and Claude 3.5 Sonnet as judge. The guide warns that re-running on current models gives different absolute values, so Kwame should measure his own baseline.